# Case study: a help desk bot that thought hard about opening hours

A retailer moved its help desk bot from Claude Fable 5.1 to `claude-fable-5-2` on the Claude API and left the system prompt alone:

```text
Answer directly without deliberating.
Keep every sentence under 10 words.
```

Two complaints followed. Simple questions took longer than the team wanted, and the replies read like telegrams.

**The slow answers.** The bot ran at `high`, the API's default level for effort, the parameter that sets thinking depth. At `high` and above, Claude Fable 5.2 thinks before almost every reply. The first prompt line was meant to prevent that, and Claude Fable 5.1 usually obeys it. Anthropic's testing found that such a line didn't stop Claude Fable 5.2 from thinking at `medium` effort and above. The remedy for easy requests that run slow or cost too much is a lower effort level on those turns, so the team lowered effort for questions about hours and store locations.

**Fast mode.** One developer proposed fast mode, which Claude Fable 5.2 offers in Messages API requests on the Claude API. The team compared prices per million tokens, in USD. Standard requests cost $8 input and $40 output, fast mode costs $16 and $80, and batch processing costs $4 and $20. Claude Mythos 5.2 has the same three price pairs. Fast mode would have doubled both rates, so the team tried lower effort first.

**The clipped prose.** Claude Fable 5.2 follows style rules closely, and a hard limit on sentence length can make its writing choppy. The team deleted the 10-word cap.

Both symptoms appeared with no code change beyond the model ID, which is why carried-over prompts need checking.